**I thought Claude for Small Business was only for back-office chores and had maybe a handful of workflows. Is that still accurate?**

That picture is out of date. As of the update that added 27 integrations, Claude for Small Business includes 43 workflows. Anthropic's announcement says that these workflows take Claude "from running the back office to growing the business," so by its account the plugin's scope extends past back-office work. Anthropic also says the workflows were built around what owners asked for on the spring tour, which makes owner requests the stated basis for their design.